An analyst covering healthcare software wants evidence that doctors actually use the AI tools their records vendors ship. Anthropic's customer story about Elation Health, a primary care electronic health record and billing platform, gives adoption figures. Elation launched its clinical AI platform in August 2025, and overall adoption of AI tools across the platform more than tripled among active clinicians after that launch. Within the portfolio, Clinical Insights, the chart summary feature powered by Claude Haiku 4.5, emerged as the fastest-adopted AI feature. Its usage doubled after the migration to Claude, and weekly prescriber usage was steadily trending upwards. The analyst keeps the two figures apart: the tripling covers all AI tools since August 2025, while the doubling covers Clinical Insights since the Claude migration.